**Q: My Zoom bot logged "RTMS webhook not received within 300000ms." What should I check?**

That error comes from `waitForRTMSWebhook(meetingUuid)` in the RTMS (Real-Time Media Streams) bot example of the Zoom plugin, a partner-built Claude plugin in anthropics/knowledge-work-plugins. The function returns a Promise that rejects once `webhook_wait_timeout_ms` has passed without the `meeting.rtms_started` event; 300000 ms is the five-minute default. Its message names three possible causes to work through: the meeting hasn't started, RTMS isn't enabled for this meeting, or the webhook endpoint is unreachable. The example catches the rejection and aborts:

```javascript
try {
    const rtmsInfo = await waitForRTMSWebhook(MEETING_UUID);
    await connectToRTMS(rtmsInfo);
} catch (error) {
    console.error('[RTMS] ABORT:', error.message);
}
```